**Q: I attached a pile of files in Claude and got "Your message will exceed the length limit for this chat." I assume that's my usage cap, so should I wait a few hours?**

This isn't the usage cap. You've hit a length limit error, which Claude shows when a message exceeds the maximum input length allowed. The full text is: "Your message will exceed the length limit for this chat. Try attaching fewer or smaller files or starting a new conversation." The message is too long and has to be shortened before you send it, so remove some attachments, use smaller files, or open a new conversation. Usage limit messages look different and mention the 5-hour limit, as in "5-hour limit reached - resets [time]."